**Q: I'm new to Claude Managed Agents. If an MCP server goes down while a dynamic workflow is running, does the whole run die? How would I even find out?**

The outage doesn't end the run by itself. When something the session depends on fails, such as the model, an MCP server or credentials, Managed Agents (beta) reports it as a `session.error` event on the stream of the failing thread. A thread is one agent's own context-isolated event stream within the session.

What happens next depends on the workflow. If the failure makes one of the run's threads fail and the workflow lets that end the run, `workflow_run.status_ended` arrives with `result.type: "error"` and `result.error.type` set to `program_error`.